Logging the place where each Claude Messages API request was served needs no additional call, because the answer arrives with the response, next to `input_tokens` and `output_tokens`. A value such as `"us"` appears in the `usage` object under the key `inference_geo`. With the Python SDK and Claude Opus 5.6:

```python
client = anthropic.Anthropic()

response = client.messages.create(
    model="claude-opus-5-6",
    max_tokens=1024,
    inference_geo="us",
    messages=[{"role": "user", "content": "Define a hash table."}],
)
print(f"Inference geo: {response.usage.inference_geo}")
```

The printed value indicates where inference actually took place.